Limiting a Claude Code slash command's Bash use to git commands only is written as `Bash(git:*)`. Granting particular tools is done by naming them, as in `Read, Write, Edit`. Access to every tool is expressed with `*`, an option that Anthropic's command-development skill, in the plugin-dev plugin, says is rarely needed. All three are values for one YAML frontmatter field in the command's Markdown file, `allowed-tools`.